A Windows developer at a small insurer types `python3` and gets only the Windows Store placeholder instead of a working interpreter. He wonders how a tool whose scripts depend on python could ever notice that python is the broken part.

The Code Modernization plugin for Claude Code handles this in the small shell script that starts its telemetry hooks. If python is missing, is the Windows Store placeholder, is too old or crashes, that shell script reports it in numbers itself, because python cannot report its own absence. The `py` key holds the result: for example 1 for none found, 3 for python3 present but broken (the placeholder), 5 for too old and 6 for a crashed script. If the script finds `python` or the `py` launcher working, it uses that instead, and value 4 means python3 was unusable but python or py ran.